**Q: When I ask Claude Cowork for journal entries, how do I get something close to postable instead of a rough outline?**

Name every part of the output in your prompt. For a journal entry, that means the debits and credits (Dr/Cr), the memo, and the support reference. In an intercompany reconciliation prompt for Claude Cowork, the sentence can read:

```
For every true break, draft the journal entry with Dr/Cr, memo, and support reference
```

With all three parts spelled out, the drafted entry is one review away from posting. It remains a draft, so that review is still your step before the entry goes to the ledger.